**Can a session bug cause preserved thinking failures, or is it always prompt edits?**

A session bug can do it alone. Preserved thinking in the Claude API, on models such as Claude Mythos 5.2 and Claude Haiku 5.5, means a `thinking` block's `signature` records the conversation that produced it: the `system` prompt, the set of `tools` and every earlier message. The API recomputes that record from what you send and requires a match.

A block from conversation A replayed under conversation B arrives with the wrong history, so the reasoning is dropped or the request fails. Ask whether your code can ever do that. The usual places are session keys shared between conversations and multiplexed users.